A trainee building a peer table of very large and very small companies wonders whether to put a median under every column, including revenue. The comps-analysis skill in Anthropic's anthropics/financial-services repository, which guides Claude in building comparable company analysis spreadsheets, separates the columns into two groups.

Comparable metrics need statistics (maximum, 75th percentile, median, 25th percentile and minimum). These are Revenue Growth %, Gross Margin %, EBITDA Margin %, EPS, EV/Revenue, EV/EBITDA, P/E, Dividend Yield % and Beta, where EV stands for enterprise value.

Size metrics do not need them. Revenue, EBITDA and Net Income are absolute amounts that vary with a company's scale, and Market Cap and Enterprise Value are not comparable across companies of different sizes. By this rule the trainee computes a median for EBITDA Margin % and can leave the revenue column without one.